**The 1.1× US-only-inference premium in Claude Code estimates**

A premium of 1.1× applies to US-only inference for data-residency workspaces. Before August 21, 2026, Claude Code's cost estimates left that premium out. The 2.1.239 release, published that day, began counting it. Someone working in a data-residency workspace on that version saw the 1.1× factor reflected in three places: the output of the `/cost` command, the status line, and the estimate used by the `--max-budget-usd` command-line flag.